**An order lookup tool for the Claude API, with a caller list and a sample input (Go)**

An order lookup needs one required string, `order_id`, and returns JSON. In this Anthropic Go SDK definition, the sample `A-1001` goes in `InputExamples`, while `"code_execution_20260120"` goes in `AllowedCallers` and the matching code execution tool sits in the same slice. That caller list plus the code execution entry is the setup for programmatic tool calling, which needs no beta header.

```go
tools := []anthropic.ToolUnionParam{
    {OfCodeExecutionTool20260120: &anthropic.CodeExecutionTool20260120Param{}},
    {OfTool: &anthropic.ToolParam{
        Name:        "lookup_order",
        Description: anthropic.String("Look up an order by id. Returns it as JSON."),
        InputSchema: anthropic.ToolInputSchemaParam{
            Properties: map[string]any{"order_id": map[string]any{"type": "string"}},
            Required:   []string{"order_id"},
        },
        AllowedCallers: []string{"code_execution_20260120"},
        InputExamples:  []map[string]any{{"order_id": "A-1001"}},
    }},
}
```